A Claude Enterprise organization that wants uploaded files inspected by its own AI security server, in addition to prompts and tool calls, needs the file checks capability of Inference hooks. This capability is in beta. It belongs to Inference hooks, the feature that holds content for the server's allow or deny verdict, so it is limited to Claude Enterprise as well. Setting it up takes the `organization:manage` permission in claude.ai, which the Owner and Primary owner roles hold and the Admin role lacks. The setup step is named **Turn on file checks (beta)**.